A startup's finance director is closing out a departing engineer's account and sees a large balance of unused vacation days. She asks whether the company must pay them.

No single answer holds everywhere, according to the wage-hour-qa skill in Anthropic's employment-legal plugin, found in the anthropics/claude-for-legal repository. PTO (paid time off) payout requirements are jurisdiction-specific: some jurisdictions require payout, some leave it to policy, and some make it depend on how the accrual plan is designed.

For the question "Do we have to pay out accrued PTO?", the skill directs Claude to research the applicable state rule along with any carve-out for accrual-cap or use-it-or-lose-it policies. Because the question concerns one employee, the jurisdiction to research is the one where the engineer works, and Claude cites the rule it finds.